**Q: I'm building a mod for Claude Code and want to show a small chart picture in my pane. Is there an element for bitmaps?**

Yes. A Claude Code mod builds its interface from elements such as text, boxes, buttons and fields, and the one for bitmaps is `Image`. It draws either a PNG or raw pixels, and it works in both the terminal and the Desktop app. The mod's type declarations list its props.

Terminal support is limited, so plan for a fallback. The picture appears in kitty 0.28 or later, Ghostty, and iTerm2 3.5 or later, with iTerm2 also needing Claude Code v2.1.305 or later. Users of any other terminal see the element's `alt` text, dimmed, where the chart would have been.